**Worked example: the June 2026 rollout of Support contacts on Claude Enterprise**

Support contacts are the members of a Claude Enterprise plan organization who can open tickets with Anthropic's human support team. The setting had a two-stage schedule: it was to become available in organization settings on June 1, 2026, and to take effect on June 8, 2026. Consider two organizations under that schedule.

**Organization A changes nothing.** The launch defaults apply: Support contacts is turned on and **Always include Admins and Owners** is checked. Those defaults preserve existing behavior. The organization's Admins and Owners keep human support access without configuring anything, and its other users get AI support because they aren't in a designated group.

**Organization B configures the setting on June 3, 2026.** An Owner finds the **Support contacts** section, makes sure the toggle is on, selects a group whose members should receive human support, decides whether **Always include Admins and Owners** stays checked, and saves. Routing doesn't change that day, because settings configured between June 1 and June 8, 2026 don't affect support routing during that window. Organization settings show a notice that the changes are pending until the feature takes effect.

**From June 8, 2026.** The setting was scheduled to apply to all Enterprise plan organizations on this date, A and B included. After it, any user in either organization who isn't designated as a support contact can only access AI support.